**Agreement workflows beyond simple execution**

"Go beyond simple execution to make complex agreement workflows effortless" is how one Claude marketplace listing states its purpose. The sentence before it promises simpler contract management: "Simplify contract management with intelligent automation powered by Docusign." Both claims come from the page for the Docusign plugin, found at claude.com/marketplace/plugins/docusign, and they describe what that plugin is offered for.